# How to prepare Claude Code 2.1.309–2.1.311 for unattended runs

An unattended run stalls if something waits for a person. Four changes released in October 2026 affect how such runs behave.

**1. Grant trust to `claude ultrareview` explicitly.** Version 2.1.309 (October 22, 2026) made the command require workspace trust. On a terminal it asks, and anywhere else it refuses. A script has two ways through:

```bash
# the flag takes no value, so the PR number or base branch goes first
claude ultrareview 482 --trust-workspace

# or turn the check off
CLAUDE_CODE_DISABLE_ULTRAREVIEW_TRUST_CHECK=1 claude ultrareview 482
```

**2. Expect dangerous deletions to be denied rather than queued.** The same release changed the prompt for dangerous `rm` and `rmdir` commands in bypass permissions mode in the Desktop app and VS Code. Instead of waiting for an answer, Claude Code began denying the command at once and returning a hint to rewrite it, so the session keeps going.

**3. Plan for MCP servers that ask questions.** An elicitation is an MCP server's request for input during a tool call. Version 2.1.310 (October 23, 2026) changed the error for a tool call that times out in a non-interactive session, such as `-p` or the Agent SDK, while that request is unanswered. The new error tells Claude that no answer came and that it should not repeat the call.

**4. Read timed-out shell results as partial.** Version 2.1.311 (October 26, 2026) improved shell commands that reach their timeout. The result began showing the output produced so far and stating that the command is still running in the background.

Run `claude --version` on the machine that executes the job to see which of these changes it has.